**One image per message, right?**

*I've been making a separate Claude API call for every picture, because I thought a user turn was limited to a single image in a single format.*

A user message can hold more than one image, and the source types may differ. With the C# SDK, add one `ImageBlockParam` per picture to the message's `List<ContentBlockParam>`. This request combines a base64 PNG, an image at a URL, and a question after them:

```csharp
AnthropicClient client = new();
string imageData = Convert.ToBase64String(File.ReadAllBytes("chart.png"));

var response = await client.Messages.Create(new MessageCreateParams
{
    Model = "claude-opus-5-6",
    MaxTokens = 1024,
    Messages =
    [
        new UserMessageParam
        {
            Content = new List<ContentBlockParam>
            {
                new ImageBlockParam { Source = new Base64ImageSource { Data = imageData, MediaType = MediaType.ImagePng } },
                new ImageBlockParam { Source = new UrlImageSource { Url = "https://example.com/chart.jpg" } },
                new TextBlockParam { Text = "What is in these images?" },
            },
        },
    ],
});
```

The first block uses `Base64ImageSource` and the second uses `UrlImageSource`.